**Shared specification: Claude Academy readers in C#, Go, Java and PHP**

Four teams in our Claude Enterprise organization read Claude Academy enrollments from the Admin API, each with its own SDK. The endpoint is closed to organizations with HIPAA readiness enabled, which we don't have, and it requires an Enterprise Admin API key with the `read:academy` scope. An enrollment records one member in one course. These rules keep the four readers consistent.

**Rule 1: sort oldest change first.** Order by `updated_at`, ascending (in Python, `order_by="updated_at", order="asc"`). The list then opens with the enrollment that changed longest ago, and a reader's next run can start from the last enrollment it read.

**Rule 2: decide completion from the status.** A course is completed when `status.type` is `completed`. The badge must not stand in for this check: not every course has one, and an issued badge can be deleted or revoked.

**Rule 3: use the badge timestamp for badges only.** `badge_issued_at` shows whether the member got the course's badge and when.

**Rule 4: use the spelling of your SDK.**

| API field | C# and Go | Java | PHP |
|---|---|---|---|
| `updated_at` | `UpdatedAt` | `updatedAt()` | `updatedAt` |
| `badge_issued_at` | `BadgeIssuedAt` | `badgeIssuedAt()` | `badgeIssuedAt` |

The enrollment's `id` is `ID` in C# and Go and `id()` in Java. It doesn't change when the enrollment does, so all readers use it to match results with records that they stored earlier.